To see which plugin marketplaces Claude Code has registered and where each one comes from, run `/plugin` in a session. The same view lets you pick a marketplace and look through its plugins, refresh its listing, change its auto-update setting, or remove it, which can uninstall plugins that came from it. All of this is on the tab named **Marketplaces**.